**Q: What are "seed documents" in litigation-legal setup, and how do I hand them over?**

Seed documents are exemplars of your own work that the cold-start interview of the litigation-legal plugin (anthropics/claude-for-legal) asks for, such as a board memo, hold template, demand letter, risk memo, case theory memo or seed brief. You have three choices: paste the contents, share a file path, or say "skip for now." The cold-start-interview skill tells Claude to make that offer and then actually wait for your reply. A skipped upload is flagged as a gap in your practice profile, the configuration file that the interview writes, so you can fill it later.